Mobbin, a platform of UI (user interface) and UX (user experience) design references, states the size of its audience in its Claude marketplace listing. According to that listing, the platform serves millions of product builders and designers across the world. The listing gives the purpose of the service as helping those people design better digital experiences.